**The model ID `claude-opus-5-6` in three SDK languages**

`claude-opus-5-6` identifies Claude Opus 5.6, one of the models that support structured outputs (responses that follow a JSON schema). How a request names it varies by language. The Claude PHP SDK can take the ID as a string, the Ruby SDK offers the constant `Anthropic::Model::CLAUDE_OPUS_5_6`, and the Rust SDK offers `Model::ClaudeOpus5_6`.

```php
model: 'claude-opus-5-6',
```

```ruby
model: Anthropic::Model::CLAUDE_OPUS_5_6,
```

```rust
.model(Model::ClaudeOpus5_6)
```

In Rust, `Model` is imported from `anthropic::types::messages`, and `.model()` is called on `MessageCreateParams::builder()`.